**PagerDuty connector for Claude Tag**

The PagerDuty connector is a connection that an admin adds to Claude Tag so that Claude can read PagerDuty incidents and on-call schedules during incident work. That access is available in any channel where the connector is on. Claude does not borrow the PagerDuty login of the person asking: it connects with a credential of its own, an API key that the admin enters when adding the connector.